**I'm new to Apify and keep seeing the word "Actors" on its Claude plugin page. What are they, and what kinds of sites do they work on?**

"Actors" is Apify's name for the tools in its marketplace, which cover web scraping, crawling, data extraction and web automation. According to Apify's listing in the Claude marketplace, Actors can be used to extract structured data from social media, e-commerce, search engines, maps and travel sites. The listing doesn't stop at those five categories: it ends the list with "or any other website." When a tool name in the Apify plugin contains the word actor, as in `search-actors` or `get-actor-run`, it refers to these Apify tools.